**An identity provider with no discovery document**

Ingrid's team at a shipping startup built a small token signer of their own. It has no OIDC discovery document, and she needs Anthropic to verify its signatures anyway.

A Claude API federation issuer, registered for workload identity federation with `POST /v1/organizations/federation_issuers`, offers two `jwks` shapes that skip discovery. With `type: "explicit_url"`, the `url` field is required and names the fixed endpoint serving the JWKS, the set of signing keys. An optional `ca_cert_pem` may accompany it.

```json
{
  "issuer_url": "https://signer.example.com",
  "name": "dock-signer",
  "jwks": {
    "type": "explicit_url",
    "url": "https://signer.example.com/keys"
  }
}
```

With `type: "inline"`, the required field is `keys`, an array holding at least one JWK (JSON Web Key) object, and no network fetch takes place. Ingrid picks `explicit_url` if her team can host a key endpoint, and `inline` if it would rather supply the keys directly.